**Custom model alias and the context window**

*I added my own alias to the `models` list in `gateway.yaml` and pointed its `upstream_model` at a large-context model. Claude Code will pick up the window from that, won't it?*

It won't. Claude Code doesn't read an alias's `upstream_model` to size its context window. In a Claude apps gateway, `models` is the admin-curated model list with per-upstream IDs, and what you write there as `upstream_model` has no effect on the window size that Claude Code assumes.

When an alias in `models` is a name Claude Code doesn't recognize, you have to correct the window for that gateway or custom model ID as a separate step. That correction is what gives the alias its underlying model's window.